**Portability or a quick launch: choosing an MCP server scaffold**

Whether an MCP (Model Context Protocol) server must be able to move between hosts decides which scaffold Anthropic's `build-mcp-server` skill advises. When portability across hosts is needed, the advice is to stay with the Express scaffold in `remote-http-scaffold.md`. When the aim is simply to have the server live, the skill says to begin with its Cloudflare Workers scaffold. The runtime is different, so Workers is not offered as a deploy target for the Express project. The Workers option is written natively for that platform.